**Q: Several of us manage the same Claude API organization, plus some automation. Can I tell who created or changed a given service account?**

The `ServiceAccount` object, which Create Service Account (`POST /v1/organizations/service_accounts`) returns, has three fields for this. `created_by_actor_id` identifies the actor that created the account, `updated_by_actor_id` the one that last updated it, and `archived_by_actor_id` the one that archived it.

Each holds a tagged ID that starts with `user_` or `svac_`, where `svac_` is the prefix of service account IDs. All three are typed as string or null, so your code should handle a null value. Note that `updated_by_actor_id` covers only the most recent update, and `updated_at` gives the time of that update.